`DocumentBlockParam.builder().fileSource(id).build()` creates a document block that refers to a Files API document in the Claude Java SDK. Here `id` is the file's identifier in the Files API. The call takes the place of a `.source(...)` call with base64 data or a URL, and the block it produces is used as document input to Claude like any other `DocumentBlockParam`.

```java
import com.anthropic.models.messages.DocumentBlockParam;

DocumentBlockParam doc = DocumentBlockParam.builder()
    .fileSource(id)
    .build();
```